The scenario rationale in the initiating-coverage skill is written documentation that Claude is told to provide for each of three cases. The bull case describes "optimistic but achievable assumptions." The base case describes the "most likely scenario." The bear case describes "downside risks and triggers." This instruction closes Step 8 of Task 2 (Financial Modeling), which builds the Scenarios tab, and the skill is part of the equity-research plugin in Anthropic's anthropics/financial-services GitHub repository.